An operations manager at a chain of bakeries, Hanna, is building a spreadsheet of identifiers from the company's Terraform data for Slack. She needs a column for the workspace and wants to know which field to copy and how to recognize a valid value.

Hanna's company uses the beta Anthropic Terraform provider, where a connected Slack workspace is an `anthropic_beta_claude_tag_slack_workspace` resource. Within its per-setting `sources` entries, the `slack_workspace` source carries exactly one attribute. It is called `slack_workspace_id`, it is a read-only string, and it holds the workspace's identifier, starting with `slws_`. It appears under `sources.guest_policy`, `sources.instructions` and `sources.model`:

```text
sources.guest_policy.slack_workspace.slack_workspace_id
sources.instructions.slack_workspace.slack_workspace_id
sources.model.slack_workspace.slack_workspace_id
```

A value starting with `T` is a different thing, Slack's own identifier for a workspace, and should go in a separate column.